To learn how long your Claude Code hooks took and how many of them ran, look in the OpenTelemetry traces (beta) for the `claude_code.hook` span. Total wall-clock time across matching hooks is in `duration_ms`, and the count of executed commands is in `num_hooks`. An event type like `PreToolUse` lands in `hook_event`, and a full name like `PreToolUse:Write` lands in `hook_name`. A missing span can mean detailed beta tracing is off: set `ENABLE_BETA_TRACING_DETAILED=1` with `BETA_TRACING_ENDPOINT` in your shell, user settings or managed settings, since project and local settings ignore them. Interactive CLI use needs organization allowlisting. Export volume is high, so keep it to debugging.